Opening an honest conversation about AI and ending with a commitment to a real task are the two ends of the path a facilitator follows with a group of teachers. What the facilitator brings to that room is the 4D Framework, made up of Delegation, Description, Discernment, and Diligence. How to do this is explored in AI Fluency for pK-12 Train the Trainer on Claude Academy.